Technical writer Oksana has a documentation plugin in Claude Code that won't work because a helper plugin it relies on is missing. `claude plugin list` prints:

```text
Dependency "<dep>" is not installed
```

A dependency is another plugin that the first one declares it needs, and this message means a declared dependency isn't installed. Oksana has two choices: uninstall the plugin that needs it, or install the dependency from her shell:

```shell
claude plugin install <dep>@<marketplace>
```

A marketplace is the catalog Claude Code installs plugins from, and the one holding the dependency might not be registered on her machine yet. If so, she adds that marketplace and then runs `/reload-plugins` in her Claude Code session. The reload installs the dependency if it can be resolved. In Oksana's case the marketplace is already registered, so the single shell command is the fix.